Dana leads a support team and wants to spread some AI training across several weekly meetings. Long lectures lose her group quickly, so she needs something that divides cleanly and gives people something to try.

The Claude Academy course "AI capabilities and limitations" has six sections she can schedule one by one:

1. Getting started (3 lessons)
2. Next Token Prediction (2 lessons)
3. Knowledge (2 lessons)
4. Working Memory (2 lessons)
5. Steerability (2 lessons)
6. Putting it all together and next steps (3 lessons)

The four middle sections each cover one property that shapes what an AI system can and can't do. Each section pairs a short explanation with a hands-on exercise, so learners feel where the edges are instead of only reading about them. The whole course takes about 3.5 hours.